Rafael, a compliance analyst teaching himself law before a career change, keeps his reading in an online file service and is tired of copying documents into his study sessions by hand. His files are in Box, and setup has just told him that it isn't hooked up.

The cold-start-interview skill of the law-student plugin, in Anthropic's claude-for-legal repository, tells Claude to explain how to connect anything that shows as not connected, and it uses Box as its example. The steps depend on where the plugin runs:

- In Claude Cowork: Settings → Connectors → Add → Box → sign in.
- In Claude Code: add the Box MCP to the config, or use `/mcp`.

Connecting Box makes document pulls automatic. The step is optional, since the plugin works without it; Rafael would simply keep pasting documents instead of pulling them.